**I've worked with plenty of REST APIs, so I assumed changing an existing federation issuer in the Claude API would be a PATCH or PUT on its URL. Is that how it works?**

The URL is the one you expect, but the method is POST. Update Federation Issuer in the Claude API is this request:

```
POST /v1/organizations/federation_issuers/{federation_issuer_id}
```

A GET to the same path retrieves the issuer, while a POST to `/v1/organizations/federation_issuers` with no ID creates a new one, so the `federation_issuer_id` segment is what distinguishes an update from a create. Authenticate with an OAuth access token that has the `org:admin` scope, from `ant auth login --scope org:admin` or a workload identity federation rule. An Admin API key will not be accepted.